Twelve photos alone never reach the 20-image threshold that tightens Claude's per-image dimension limit. Attach ten PDFs to the same request, though, and the count becomes 22 on Claude Models on Google Cloud (Google managed) and on Amazon Bedrock, so the tighter limit covers all twelve photos. The reason is platform-specific counting: those two platforms include document blocks alongside `image` blocks. Keeping each image's width and height at 3,000 px or less stays within the limit on all platforms.